**I moved all my reference PDFs into a Claude project. That means they're free now and won't touch my usage credits, doesn't it?**

Not quite. Keeping frequently used documents in project knowledge is recommended over re-uploading them, but the content isn't exempt. When a conversation uses documents stored in project files, they count toward that conversation's context. On paid Claude plans (Pro, Max and Ultra), usage credits are the pay-as-you-go funds that cover work beyond your included limits, and they apply to every token processed. Project content is part of that total, so once you're running on credits, tokens from your project documents are billed along with the rest.